The office moved its guest Wi-Fi sign-up to a new form, and Beatriz, the office manager, updated Claude's guidance. She went back to yesterday's Slack thread, asked again, and got the old answer. It looked as though the edit had failed.

In Claude Tag, a thread already underway keeps the instructions and skills it started with, so a changed answer should be checked in a fresh thread. That holds however the update ships.

The update itself is made wherever the runbook, the team's set of settled answers, lives:

- In a document: edit the document.
- In the **Channel instructions** field on the channel's Configure page: edit the field and save it.
- In a skills repository, a git repository attached to the channel: merge a pull request.

Beatriz confirms that she saved the field, then asks the Wi-Fi question in a new thread.